**Future spam prevention measures for the MCP Registry**

Stricter rate limiting, AI-based spam detection and community reporting capabilities are future spam prevention measures under consideration for the MCP Registry, the official metadata repository for public Model Context Protocol (MCP) servers, currently in preview. They are not among the mechanisms it uses today. The current ones are namespace authentication requirements, character limits with regex validation on free-form fields, and manual takedown of spam or malicious servers by the registry maintainers.